"Auth failed" is an error that can occur when joining a Zoom Video SDK session. In the Video SDK troubleshooting reference of the Zoom plugin, a partner-built Claude plugin in the anthropics/knowledge-work-plugins repository, the possible cause given for it is invalid SDK credentials. The reference's solution is to check the SDK Key and the SDK Secret.